**Writing team guidelines: which Claude streaming call do we standardize on?**

*I'm drafting conventions for our Python services. My instinct says the lowest-level call, `messages.create(stream=True)`, is the "proper" one and helpers are for beginners. Agree?*

No, Anthropic's recommendation points the other way. For streaming from the Claude API with the Anthropic Python SDK, the recommended path is the `client.messages.stream()` helper. It accumulates state while the response comes in, and it exposes `text_stream` for incremental text and `get_final_message()` for the assembled message.

```python
with client.messages.stream(
    model="claude-opus-5-6",
    max_tokens=64000,
    messages=[{"role": "user", "content": "Explain tides"}]
) as stream:
    for text in stream.text_stream:
        print(text, end="", flush=True)
```

List `messages.create(..., stream=True)` as the exception in your guidelines. It suits code that needs only the raw event iterator and wants lower memory use, and it accumulates no final message.